**Branching on the cause of a plugin error in code**

To react differently to failures that share a status, a Plugins API client (Claude Enterprise) needs a cause it can match on. A name collision, for example, arrives as an `invalid_request_error` containing this object:

```json
"details": {
  "error_code": "plugin_name_taken",
  "plugin_id": "plugin_01Hq3vX8kZcN2mB7pR4tY9wL"
}
```

The field to match is `error.details.error_code`, present where a status has causes worth separating. A cause involving a version supplies `error.details.plugin_version_id`. For a support request, copy the body's top-level `request_id`.